A business student writing notes on European rules about personal data wants to see how a working tool condenses them for operations teams.

One such condensation sits in the compliance-tracking skill of Anthropic's Operations plugin. The skill's table of common frameworks says that GDPR focuses on data privacy in the EU. It gives four key requirements: consent, data rights, breach notification and a DPO, the last written only by its initials. The full row is:

```
| GDPR | Data privacy (EU) | Consent, data rights, breach notification, DPO |
```

The student can cite this as the skill's own summary, found in `operations/skills/compliance-tracking/SKILL.md` in the GitHub repository anthropics/knowledge-work-plugins. "GDPR" is also among the phrases that the skill's description lists as triggers.